**Who wrote a `user.custom_tool_result`? (Claude Managed Agents, async tools)**

A `user.custom_tool_result` event carries the result of a custom tool call, but in a Claude Managed Agents session with async tools your client isn't its only possible author. A script that the agent started can send the result itself, provided the script's calls can use a credential that the API accepts for that purpose. Such a result is therefore no proof of approval. Any result appearing before your client has sent its own came from elsewhere. For a result that appears later, the call ID doesn't identify the writer.